The anthropic-sdk-rust `CLAUDE.md` says test fixtures are built from what the server sends, and the keys and IDs in them are kept obviously fake. In a stream fixture, a key that the server omits is left out rather than set to `null`. Cases that differ only in input share one parameterized test. A test that changes an environment variable or other process state puts it back.